In a résumé-editing tool, a hand-built map of string buffers glues together fragments of the agent's cover letter so the browser can show the text growing. The developer would like to delete that code.

The Anthropic Go SDK has a ready replacement for Claude Managed Agents (beta). Live previews arrive as deltas (partial message pieces) once the stream is opened with `EventDeltas`, and `anthropic.BetaManagedAgentsEventAccumulator` assembles them. `acc.Accumulate(event)` is called on every event, whatever its type. When the event is an `event_delta`, `acc.AgentMessageText(event.EventID)` returns the message text so far.

```go
stream := client.Beta.Sessions.Events.StreamEvents(ctx, session.ID, anthropic.BetaSessionEventStreamParams{
    EventDeltas: []anthropic.BetaManagedAgentsDeltaType{"agent.message"},
})
defer stream.Close()

var acc anthropic.BetaManagedAgentsEventAccumulator
for stream.Next() {
    event := stream.Current()
    acc.Accumulate(event)
    if event.Type == "event_delta" {
        fmt.Println(acc.AgentMessageText(event.EventID))
    }
}
if err := stream.Err(); err != nil {
    panic(err)
}
```